Someone already chatting with Claude for free skips the account creation that newcomers go through at claude.ai. After logging in, the path matches theirs exactly: Settings > Billing, the "Upgrade plan" button, "Get Pro plan" at claude.ai/upgrade, a monthly or annual billing period, payment details, and finally "Subscribe". That sequence turns an existing free account into a Claude Pro subscription.